**Questions about remote and unattended work in Claude Enterprise custom roles**

These answers apply to members of a Claude Enterprise organization whose role is set to "Custom."

*Which capability lets a Cowork task continue across devices?*
"Cowork in the cloud" does. Tasks run on Anthropic's infrastructure in place of the member's computer and can keep running across desktop, web, and mobile. The Cowork capability grants access to Claude Cowork, and "Chat and Cowork unified" grants the new unified Claude experience that merges chat with Cowork.

*Why did scheduled Cowork tasks stop being available after a role edit?*
Check Scheduled tasks, previously named Routines. It governs scheduled and webhook-triggered routines that run Claude Code autonomously in the cloud. Switching it off also disables scheduled tasks for Cowork in the cloud and scheduled routines in unified Claude.

*Can a scheduled task reach files on a member's computer?*
That depends on Computer access, which covers the computer's files, apps, and browser when reached from scheduled tasks, Claude on the web, or Claude Mobile. Unified Claude chats that connect to the computer fall under it as well. Sessions run from Claude Desktop on that computer aren't affected, and neither is Claude Code remote control, a separate capability.

*Is Computer access the same as computer use?*
No. "Computer use (beta)" lets Claude see the screen and use apps the user allows. It applies in Chat and Cowork unified, in Claude Code (the Code tab in Claude Desktop, and the terminal on a Mac), and in Claude Duet for Mac, and it is reaching organizations gradually.